A newly hired corporate counsel has no list of filing deadlines at all and wants to build one from the company's roster of subsidiaries. Mode 1 (Initialise) of the entity-compliance skill, part of Anthropic's claude-for-legal corporate-legal plugin, does that job. It runs when no tracker exists, or with `--rebuild` to regenerate the tracker from scratch.

Its first step is to load the entity table. Claude reads this file and goes to the table under `## Entity Management`:

```
~/.claude/plugins/config/claude-for-legal/corporate-legal/CLAUDE.md
```

If the table was populated from the org chart upload at cold-start, the plugin's first-run interview, Claude uses it directly. If it is not populated, Claude asks him either to run the cold-start module or to provide the entity list himself. The interview starts with:

```
/corporate-legal:cold-start-interview
```